**Q: Aren't the Claude Agent SDK and Claude Managed Agents two names for the same product?**

No, they are separate offerings, and what separates them is where the agent runs. An agent built with the Claude Agent SDK runs in a process that you operate. An agent on Claude Managed Agents runs in Anthropic's managed infrastructure. They do share a role, which may explain the confusion: each provides the agent loop, tool execution, and runtime, so you are not sending every Claude API request and handling every response by hand. Pick the Claude Agent SDK when operating the agent's process is your job, and pick Claude Managed Agents when you want Anthropic's infrastructure to host it.